**A field is either the literal "USD" or null. How is that written?**

*I know `"type": ["string", "null"]`, but this one uses `const`.*

The type list is the normal way to allow null in Claude's structured outputs, replacing OpenAPI's `nullable`, which returns a 400 error. Your field falls under the exception. When a schema has `enum`, `const` or `allOf`, make it one branch of an `anyOf` and make `{"type": "null"}` the other branch:

```json
{
  "anyOf": [
    { "const": "USD" },
    { "type": "null" }
  ]
}
```

The approach is the same for JSON outputs and strict tool use (`strict: true` on tools). Some rules and limits differ on Claude 5.5 and earlier models.